The service account whose workspaces you want to see is identified in the URL itself. Its ID goes between `/v1/organizations/service_accounts/` and `/workspaces` as a string, and this is the only path parameter, named `service_account_id`. A request may also carry an `anthropic-version` header, an `anthropic-beta` header, or both, and each of them is optional. These inputs belong to List Workspaces For Service Account, a beta GET endpoint of the Claude API.